**Q: I'd like to add an integration to Anthropic's Rust SDK that needs an outside package. I assume people who don't use the integration shouldn't have to pull that package in?**

That's right. The CLAUDE.md of the anthropic-sdk-rust repository says an optional integration doesn't add its dependency for users who don't use it. More broadly, it asks contributors to avoid a new runtime dependency unless it's absolutely necessary, so first check whether the integration needs the package at all. There is also a rule for failure: where an optional dependency can be missing at runtime, the code that needs it fails with an error that names the package to install.